One spelling or two? That is the difference between Rust and TypeScript when reading the unique ID of a Claude API request. Rust code calls `request_id()` whether the call succeeded or returned an error response, and it turns to `.with_response()` for additional headers. In the Anthropic TypeScript SDK, success and failure differ, with `_request_id` on a top-level response object and `requestID` on an SDK error. Further headers there come from `.withResponse()`.